At a travel startup, Dmitri notices that some customer questions set off a long run of online lookups. His workaround is a line in the prompt asking for no more than three searches, but he would rather set a ceiling in the request itself.

The Claude API's web search tool has a parameter for that ceiling. In the beta Messages endpoint (`POST /v1/messages`), the version `web_search_20250305` accepts `max_uses`, an optional number giving the maximum number of times the tool can be used in the API request. The lowest value it takes is 1.

```json
{
  "type": "web_search_20250305",
  "name": "web_search",
  "max_uses": 3
}
```

With this definition, web search can be used at most three times in that request. The count applies to the API request that carries the definition.